The Quick Start Path in the Zoom plugin's `video-sdk/linux` skill, from Anthropic's knowledge-work-plugins repository, is a five-step order for people new to the Zoom Video SDK for Linux. It begins with reading the SDK architecture pattern (Singleton → Delegate → Subscribe). Next comes understanding that Linux has no Canvas API and works with raw data only. The third step is implementing the JWT and session join code. The fourth is setting up the environment, meaning PulseAudio and the bundled Qt5 libraries. Implementing features comes last.